**Q: I manage our Anthropic organization with Terraform. Can I look up where our OpenTelemetry traces are being sent without leaving my configuration?**

Yes. The Anthropic Terraform provider, published as `anthropics/anthropic` and currently in public beta, includes a data source called `anthropic_beta_telemetry_destination`. It reads one OpenTelemetry destination. A destination combines four things: an OTLP/HTTP endpoint, the request headers sent with every delivery to that endpoint, the setting for what the exported spans contain, and the set of workspaces it covers.

```hcl
data "anthropic_beta_telemetry_destination" "example" {
  destination_id = "tdst_..."
}
```

Because the provider is beta pre-release software, Anthropic warns that breaking changes may arrive and require updates to your configuration.